Standard prompt caching on the Claude API, used without speculation, leaves all the work until the user submits. The first request that carries a large context has to load that context into the cache and also generate the response, so time to first token is long. Speculative prompt caching, a Claude Cookbook pattern, changes the order: a one-token request creates the cache while the user is still typing, and the submitted question is then answered using the warm cache.